# Local and Remote Sessions in the Claude Compliance API: A Comparison

The Claude Compliance API groups session data under two path prefixes, `/v1/compliance/apps/sessions/local` and `/v1/compliance/apps/sessions/remote`. Remote sessions are Cowork sessions that run in Anthropic-managed cloud environments. The two families use different identifiers in their paths: `local_session_id` for local sessions and `claude_remote_session_id` for remote ones.

| Task | Local sessions | Remote sessions |
|---|---|---|
| List sessions | `GET /v1/compliance/apps/sessions/local` | `GET /v1/compliance/apps/sessions/remote` |
| Read a transcript | `GET /v1/compliance/apps/sessions/local/{local_session_id}/messages` | `GET /v1/compliance/apps/sessions/remote/{claude_remote_session_id}/messages` |

Both list endpoints have the same reach: they return sessions across the organizations that the calling key may read.

For local sessions, the API also offers a call that retrieves one session by its identifier:

```
GET /v1/compliance/apps/sessions/local/{local_session_id}
```

Adding `/messages` to that path changes the request from the session to its transcript. A local transcript is ordered oldest-first by default, so a response in the default order starts at the earliest message.

The remote messages endpoint also returns the transcript of a single session, and its contents are defined by category. User prompts, assistant responses, and tool calls along with their results are part of the transcript. Two kinds of content are left out: thinking blocks and images. A remote transcript therefore shows what the user asked, how the assistant replied, and which tools were called with what results, but it carries neither the thinking blocks nor the images from that Cowork session.